A team lead reviews every plugin command before colleagues use it, and his first question is always what tools the command asks for and what it reads before starting.

For the configure command of the hookify plugin (in Anthropic's anthropics/claude-plugins-official repository), the frontmatter answers the first part:

```
---
description: Enable or disable hookify rules interactively
allowed-tools: ["Glob", "Read", "Edit", "AskUserQuestion", "Skill"]
---
```

The five tools match the steps of the command. `Glob` finds the rule files, `Read` opens them, `AskUserQuestion` lets the user choose which rules to toggle, and `Edit` changes their `enabled` value. As for the second part, the command tells Claude to load the `hookify:writing-rules` skill first, so that it understands the rule format before it reads or changes any rule file.